**Q: We've got individuals using agents fine, but rolling them out across a team is messy. What does Notion think the real obstacle is?**

A: Notion product manager Eric Liu, interviewed by Anthropic about Notion's work with Claude Managed Agents, argues that "the challenge of deploying agents at scale is really about collaboration." Agents currently feel very one-to-one, he said, with one person and one agent in an interface, while a whole team needs approval processes and more. Liu sees this as fundamentally the same problem Notion solved before for human collaboration. Now that humans and agents work together, he said, many of the same patterns turn out to be critical, including suggested edits, version history and shared knowledge bases.